An esports league serves match statistics to Claude from a cluster synced by Argo CD. Before rotating the installer-generated root certificate, a developer wants to know what to check and how to load a token without typing it into a command line.

For a Claude Enterprise MCP tunnel whose certificate authority (CA) setup created, check the Argo CD Application (or `values.yaml` on Helm) and correct any difference: `tunnel.domain` is set, `setup.skip` isn't `true`, and `certificates` has only `setupTokenSecret`, naming the `tunnel-setup` Secret.

Then recreate that Secret, pasting the Owner-created setup token at the silent prompt:

```bash
kubectl -n mcp-tunnel delete secret tunnel-setup --ignore-not-found
(
  printf 'Setup token: '; read -rs TOKEN; echo
  [ -n "$TOKEN" ] && printf %s "$TOKEN" |
    kubectl -n mcp-tunnel create secret generic tunnel-setup \
      --from-file=setup-token=/dev/stdin
)
```

Success prints `secret/tunnel-setup created`. Use your install's name if it isn't `mcp-tunnel`.